`.proxied` is the authentication mode in the Claude for Foundation Models Swift package (beta, for the OS 27 betas) that sends production traffic through a back end you run. The relay at `baseURL` attaches the Claude API credential on the server, so no key ships inside the app. Whatever you put in `headers` accompanies every request and lets the proxy authorize its caller. Pass `[:]` when the proxy needs no headers.

```swift
ClaudeLanguageModel(
  name: .sonnet5,
  auth: .proxied(headers: ["X-App-Token": "..."]),
  baseURL: URL(string: "https://api.example.com/claude")!
)
```